`source` and `spend_limit_id` are two fields of SpendSummary, the per-member report row in the Claude Enterprise Admin API (public beta, Enterprise plans with usage credits enabled). `source` is the scope in the spend limit hierarchy from which the member's `amount` was resolved, and it equals the row's `scope` when the member has a per-user override. `spend_limit_id` is the ID of the SpendLimit that `source` resolved to. A key with the `read:spend_limits` scope can fetch that SpendLimit:

```bash
curl "https://api.anthropic.com/v1/organizations/spend_limits/spl_01AbCdEfGhIjKlMnOpQrSt" \
  -H "x-api-key: $ANTHROPIC_ADMIN_KEY"
```